The variance line is the part of the payroll-prep skill's run sheet, in Anthropic's Small Business plugin, that explains a change in payroll from one pay period to the next. Any move of over 10% from the prior period gets one sentence naming the driver, meaning the cause of the change. There is a condition attached: if the driver cannot be identified from the data, the skill tells Claude to say that instead of offering a theory.